**I've been making Teable apps through the in-app chat, but I'd much rather work on my own computer with Claude. Is there something in the Teable plugin for that?**

There is: `teable-app-builder`, one of the components in Teable's plugin for Claude. It is meant for building, changing, running and publishing a Teable app from your machine, using the `teable` command-line tool (CLI) instead of the in-app chat. A Teable app here means an App Builder app, which is Next.js on Teable data. Keep in mind that App Builder itself and the AI steps in apps run on AI models that Teable operates, so, according to Teable's listing, Teable's models write those results and Claude does not.